**Quality matters more to us than holding cost flat. Which advisor lifts Sonnet the most?**

*Complex tasks, Claude API. We also have a smaller Haiku job if that changes anything.*

Choose Claude Fable 5.2. In the advisor tool (beta), Sonnet remains the executor, the model that carries out the task, and consults an advisor model for a plan or course correction. For Sonnet on complex tasks, Claude Fable 5.2 is the advisor that maximizes the quality lift.

Your Haiku job can use a Fable advisor too, if it needs a step up in intelligence. Expect that to cost more than Haiku alone and less than moving the executor to a larger model.

Outcomes in both setups depend on the task, so evaluate them on your own workload.